When a request mentions "meeting sdk component view", "zoommtgembedded", "zoomapproot" or "custom meeting ui", it matches trigger phrases in the partner-built Zoom plugin for Claude. Those phrases point to guidance on embedding Zoom meeting components through a Promise-based API, the approach known as Zoom Meeting SDK Web Component View. The skill that holds this guidance is named `zoom-meeting-sdk-web-component-view`. It carries the setting `user-invocable: false`, and the plugin containing it is published in Anthropic's knowledge-work-plugins GitHub repository.